**Context use and cache invalidation in requests that think**

A developer may be estimating how much of the Claude context window a conversation occupies, or investigating why the prompt cache was invalidated. If the Claude API application uses thinking, that feature is relevant to both tasks: its content takes up room in the window, and some changes invalidate the cache. Claude Platform groups these behaviors under the topic of thinking context and caching.